**Using a feature before it joins the standard API**

Some experimental features and new model capabilities on Claude Platform can be used ahead of their arrival in the standard API. The mechanism for this early access is the beta header. A developer who wants the beta advisor tool, where a faster executor model is guided by a stronger advisor model, sends the beta header `advisor-tool-2026-03-01` with Messages API requests.